A private equity fund closely monitoring a small set of companies and a hedge fund looking for macro industry trends have very different use cases, according to Setareh Lotfi of Aura Intelligence. Lotfi said in an Anthropic case study that one feature serves both. Clients define their own personalized data set, and it is delivered on a schedule personalized to them. Aura calls this feature Reports.